`runner-scaffold.mjs` from the claude-api skill is not a replacement for an eval runner that a project already has. An existing runner for a Claude app stays in place. The scaffold then serves as a checklist: before a hillclimb loop (repeated rounds of adding and comparing variants) starts, the existing runner is checked for the same properties, such as resume, backoff, a per-case wall-clock ceiling, a failure sidecar and a harness-integrity gate.